**Troubleshooting: the team is maintaining the wrong parts of its Claude agent**

*Symptom.* Engineers spend their time on plumbing they never meant to own, or they want to change a part of the agent that someone else runs.

*Likely cause.* The project is on a build path that doesn't fit the team. Developers can build with Claude in three ways: the Messages API, the Claude Agent SDK and Claude Managed Agents. What separates them is the balance between the control the developer retains and the implementation work handed to Anthropic. Much of that balance concerns the agent loop, the repeating cycle in which Claude is called, the tools it asks for are run, and the results go back to it.

*Case 1: "We're tired of writing the loop, but we want the agent in our own process."* This workload comes with the Messages API, where the developer authors the loop and operates the tools and infrastructure. Look at the Claude Agent SDK, the middle option. It supplies the loop and the tool execution, and the developer still operates the process they run in.

*Case 2: "We don't want to operate a process for the agent either."* The Claude Agent SDK leaves that job with the developer. Claude Managed Agents removes it, because Anthropic hosts the runtime along with the loop and tool execution. No other path hands over as much.

*Case 3: "We want to write every step of the loop ourselves."* Choose the Messages API. It offers the greatest control of the three, and the team takes on the loop, tools and infrastructure in return.